Dmitri's remote MCP server has served an internal support team for months through URLs typed into each client. He hears about a new discovery format and worries that adopting it, or skipping it, will break those setups.

Neither choice breaks anything. MCP Server Cards, the static documents that describe a remote Model Context Protocol server before connection, are optional and fully backward compatible under SEP-2127 (created 2026-01-21, now Final). If Dmitri publishes no card, his server keeps working through standard MCP connections and runtime discovery. If he publishes one, clients without card support can ignore it and connect using their configured endpoints, as they do today.

He also has no handshake code to rewrite, because cards require no changes to core MCP protocol messages or connection flows.